**Worked example: preparing an IP-filtered network for an MCP tunnel**

A team plans to install a Claude Enterprise MCP tunnel stack with Helm on a Kubernetes cluster. Its firewall filters by IP address, it runs a registry mirror, and its organization has a Claude IP allowlist. Two separate controls need attention: the team's firewall decides where the cluster may connect, and the allowlist decides which addresses Anthropic accepts.

**Step 1: connections to Anthropic.** The team opens Anthropic's IP addresses page, takes the ranges listed as inbound, and allows outbound TCP 443 to them.

**Step 2: install and upgrade traffic.** Helm, the cluster nodes, and Docker need TCP 443 to `us-docker.pkg.dev` or to a registry mirror, and the team picks its mirror. For verification with cosign before an install or upgrade, it allows TCP 443 to `us-docker.pkg.dev` and `tuf-repo-cdn.sigstore.dev`.

**Step 3: the MCP servers.** The stack's proxy, `mcp-proxy`, must reach the team's MCP servers at runtime. The team reads the ports and protocols from its configured routes and allows those.

**Step 4: the allowlist.** Because the Claude IP allowlist covers setup tokens and connect tokens, an Owner or Primary Owner adds the cluster's egress address. Skipping this makes setup fail with 403, or makes the tunnel client log `HTTP 403 Forbidden`.

**Later: the egress address changes.** An Owner updates the allowlist. Anthropic checks addresses when setup runs and when a tunnel client connects, so a connected client meets the change at its next connection, within 24 hours.